**Tracking breaking changes in an MCP extension under trial**

A changelog entry, tied to the revision that introduces it, is mandatory for each breaking change at one stage of the Model Context Protocol (MCP) extension lifecycle. Such changes are permitted there, though they SHOULD be rare, grouped together and announced before merge in the Working Group or Interest Group channel. Additions like capability flags or new optional fields are the preferred way to evolve. Extension Maintainers sign off on all of this, with no more review from the Core Maintainers. In SEP-3392 (created 2026-09-25), this is how the Beta stage iterates.